"Draw me a chart of how we handle equipment returns," a warehouse coordinator named Luis types into Claude, and then he stops before sending. The actual rules live in a PDF that the operations team wrote last year, and Claude has never seen it.

When the goal is a process flowchart, the required context for Claude is an uploaded file of the procedure document itself, for example a PDF. Claude reads that document to identify the structure of the procedure, its decision points and its flow logic, and those three things are what it maps out visually. Luis therefore attaches the returns PDF to the chat along with his request, so the chart is built from the written rules that his warehouse follows.